During code review on a furniture maker's quoting tool, a Go developer proposes removing the nightly cleanup job. Price sheets uploaded to Claude now carry a two-day lifetime, and a new comment in the code reads "file is definitely erased after 48 hours."

That comment promises more than the feature does. In the Claude API's Files API, expiry is set at upload through `ExpiresInSeconds` on `anthropic.FileUploadParams` in the Claude API Go SDK (1.65.0 or later, via `client.Files` with no beta header). After a file expires, a message that references it fails. Expiry is not a guaranteed-deletion control, however. Before relying on it for data handling, the team should read the File expiration part of the Files API documentation at `https://platform.claude.com/docs/en/build-with-claude/files.md`, and decide about the cleanup job and the comment after that.